**`default_config` and `configs`**

Within an `agent_toolset_20260401` tool entry for Claude Managed Agents, `default_config` applies to every tool in the set, and each entry in `configs` overrides one specific tool by name. This Python entry enables the tools under the `always_allow` permission policy and then disables the two web tools, because the analysis is offline:

```python
{
    "type": "agent_toolset_20260401",
    "default_config": {
        "enabled": True,
        "permission_policy": {"type": "always_allow"},
    },
    "configs": [
        {"name": "web_search", "enabled": False},
        {"name": "web_fetch", "enabled": False},
    ],
}
```